During the off-season, a tax-preparation firm wants its document agent to stop launching large parallel batches. A developer cleared the setting with `null`, yet new sessions still started them.

Those batches are dynamic workflow runs in Claude Managed Agents (beta), where the agent writes a workflow and runs it across many threads. In an `agents.update()`, `null` puts a member back to its default, and the default for `workflows` is enabled. So `workflows: null` does not turn the feature off. The update has to state the disabled type:

```json
{
  "multiagent": {
    "type": "multiagent_20261001",
    "workflows": {"type": "disabled"}
  }
}
```

Workflows then stay off until a later update turns them on again. That later update changes the member's `type`, so it must resend `inline_agents` and `predefined_agents`. Sessions that already exist keep the setting they copied at creation.